**Saved checkpoints after a signing key rotation**

A saved checkpoint, a signed commitment to the entries of Anthropic's Access Transparency transparency log (beta), stays a valid starting point after the signing key rotates. The append-only proof from it to a new checkpoint does not depend on which key signed the saved one. Because a checkpoint commits to the whole history, verifying one signed by the new key, plus a consistency proof leading to it from your saved checkpoint, also covers every earlier entry.